The most recently created certificate comes first when the Claude API lists a tunnel's certificates, because results are sorted by `created_at` in descending order. Those entries, each a `BetaTunnelCertificate`, fill the `data` array of the List Tunnel Certificates response. Beside that array sits `next_page`, which is either a cursor string or null once the results are exhausted. Requests need `anthropic-beta: mcp-tunnels-2026-06-22`, and this research-preview Tunnels API can change with no deprecation period.